Hannah, a technical writer, turned off a style-checking skill on claude.ai. It then disappeared from Claude Code, and she wants its files back without rewriting them from memory.

When the claude.ai sync removes a skill (a reusable prompt) or a plugin, the folder can still be recovered for a while. This happens after one is switched off on claude.ai or after syncing is stopped. Hannah can recover hers from these locations:

```
~/.claude/skills/.trash/
~/.claude/plugins/.trash/
```

The normal deadline is the `cleanupPeriodDays` setting, 30 days by default. Claude Code can delete a folder earlier in two cases. One is a folder more than 7 days old that has three newer copies. The other is a `.trash/` directory containing more than 1,024 folders.